**Check the body size limit before uploads include content (Inference hooks)**

Default request body limits on many servers sit far below the 64 MiB that an AI security server has to accept once uploaded files are included in requests. A Claude Enterprise organization using Inference hooks file checks (beta) should confirm that limit first; only then does an Owner turn on **Send file content**. The other route shrinks upload requests (file frames) to fit what the server takes, though it leaves requests with conversation transcripts (prompt frames) as large as before. An Owner does this by lowering **Largest file size (MB)**.